# How a Managed Agents multiagent session is structured

Claude Managed Agents, a beta that uses the `managed-agents-2026-04-01` header, lets one agent, the coordinator, hand work to other agents inside a single session. The agents listed for it to call form its roster, and each agent runs in its own thread, a context-isolated event stream.

**Configuration belongs to the agent.** The roster is declared through `multiagent`, a top-level field of the coordinator agent. It is neither an argument to `sessions.create()` nor an entry in `tools[]`. Changing who the coordinator can call therefore takes two steps: update the coordinator agent, then start a session that references it.

**Delegation goes one level deep.** Only the session's coordinator delegates. An agent that has `multiagent` set in its own config cannot be placed on a roster, and trying it fails the create or update with a validation error. This rule covers either `multiagent` type, and disabling workflows on the rostered agent does not exempt it.

**Files are common, context is private.** All threads work in the same container and see the same filesystem, but conversation history and tools stay with each thread. A subagent has not read the user's exchange with the coordinator. Whatever it needs to act on has to be stated in the delegated message or written to disk.

**The roster is not always the full list of delegates.** On the `multiagent_20261001` type, the `subagents` setting starts out enabled, and so does its `inline_agents` option. Inline agents are agents that the coordinator defines itself, so with these defaults it can delegate to them in addition to any rostered agents.